**Server-side Auto mode checks setting**

The **Server-side Auto mode checks** setting does nothing when Claude Desktop on 3P uses Anthropic's Claude API as its inference provider, meaning `inferenceProvider` is set to `anthropic`. An administrator with that provider who follows "Test Auto mode checks on one device", the procedure for confirming that the provider reviews Claude's actions in Auto mode, skips any instruction that mentions the setting.